Two IDs are already sitting in shell variables for a developer of a car-wash membership assistant: `AGENT_ID` for his agent and `ENVIRONMENT_ID` for the stack's `compose-sandbox` environment. What he lacks is a live conversation.

In Claude Managed Agents, he gets one by starting a session from an agent ID and an environment ID. With the `ant` CLI pointed at his self-hosted Docker Compose development stack, he creates the session and then attaches his terminal to it:

```bash
SESSION_ID=$(ant beta:sessions create --agent "$AGENT_ID" \
  --environment-id "$ENVIRONMENT_ID" --transform id --raw-output)
ant beta:sessions connect "$SESSION_ID"
```

With `--transform id --raw-output`, the first command outputs the session's ID, which lands in `SESSION_ID`. The second opens a chat view where he types messages to the agent. It needs an interactive terminal. Without one, he sends messages with `ant beta:sessions:events send` and reads replies with `ant beta:sessions:events list`.